**I wrote an invite report for our old Console org using `roles[]=admin`. Now I'm adapting it for Claude Enterprise. The role values are the same everywhere, right?**

They aren't. On List Invites (`GET /v1/organizations/invites`, in the Claude API's beta organization API), the values that `roles[]` accepts depend on the organization type. Claude Enterprise organizations accept `user`, `owner`, `primary_owner`, `membership_admin` and `managed`. The `admin` value in your report is in the Console and API set, not the Enterprise one, and `user` is the only name the two sets share. An Enterprise query for owner invites could repeat the parameter like this, with the values OR'ed:

```
GET /v1/organizations/invites?roles[]=owner&roles[]=primary_owner
```